A Compliance API download that unzips to numbered Word files and no `files.json` is the export of a Claude Doc. Each text tab becomes its own file, ordered as the tabs are and named by the pattern `NN-<tab id>.docx`, with numbering that begins at `01`. When only one text tab exists, the archive's sole file is `01-document.docx`. This output comes from `GET /v1/compliance/apps/code/artifacts/{artifact_id}/content` for Artifacts of `artifact_type` `claude_docs`, and the query parameter `multi_file_format=zip` is required to get it.